**Which install command fits which machine**

On a Windows machine, a developer can use PowerShell with `irm https://claude.ai/install.ps1 | iex` or WinGet with `winget install Anthropic.ClaudeCode`. The shell script for macOS and Linux is fetched and run with `curl -fsSL https://claude.ai/install.sh | bash`, and Homebrew users have a cask, `brew install --cask claude-code`. All four routes set up the same terminal coding agent, Claude Code, which then launches from inside any repository with a single command:

```
claude
```